**Worked example: one batch through `runCreateWorker`**

The Zoom plugin's distributed meeting fallback reference (anthropics/knowledge-work-plugins) advises limiting queue consumer concurrency to protect downstream Zoom API quotas, alongside keeping webhook ingress stateless so it can autoscale safely behind L4/L7 load balancers. Its high-volume worker, `runCreateWorker(queue, deps, concurrency = 8)`, puts the concurrency advice into code. The limiter settings and job outcomes below are illustrative.

The worker receives eight jobs and starts them in parallel. Each job first checks the circuit breaker, a guard that blocks calls after repeated failures. An open breaker sends the job back through `retryLater(job, 30_000)`. Assume it is closed:

```ts
try {
  await deps.limiter.take();
  await deps.createMeeting(job);
  deps.breaker.recordSuccess();
  await queue.ack(job);
} catch (e: any) {
  deps.breaker.recordFailure();
  const delay = backoff(job.attempts, 500, 60_000);
  await queue.retryLater({ ...job, attempts: job.attempts + 1 }, delay);
}
```

The limiter is a `TokenBucket(capacity, refillPerSec)`. With `new TokenBucket(5, 2)` it begins holding five tokens, so five jobs proceed straight away. The other three find less than one token and check again every 100 ms, while the bucket gains elapsed seconds times 2, never rising above 5.

Suppose three jobs fail. The `backoff` helper computes `exp = Math.min(maxMs, baseMs * 2 ** attempt)` and adds `Math.floor(Math.random() * Math.min(250, exp / 4))` as random jitter.

| `job.attempts` | `exp` | Jitter stays below |
|---|---|---|
| 0 | 500 ms | 125 ms |
| 3 | 4,000 ms | 250 ms |
| 7 | 60,000 ms (capped from 64,000) | 250 ms |

Each failed job returns to the queue with its attempt count raised by one, and each successful job is acked.